**Code review flagged my `ApiEnum` wrapper on effort**

*A reviewer says my Claude request code in C# is overcomplicated. I was planning to build an `ApiEnum<string, Effort>` by hand and attach it to `MessageCreateParams` beside `Model`. What is the idiomatic version?*

Two things can change. First, the placement: in the Claude C# SDK, effort is not a top-level request property, so it does not sit beside `Model`. It lives inside `OutputConfig`. Second, the wrapper is unnecessary, because `ApiEnum<string, Effort>` converts implicitly from the `Effort` enum. Assign the enum member and let the conversion happen:

```csharp
var response = await client.Messages.Create(new MessageCreateParams {
    Model = "claude-opus-5-6",
    MaxTokens = 16000,
    OutputConfig = new OutputConfig { Effort = Effort.High },
    Messages = [new UserMessageParam { Content = "Review this design" }],
});
```